A technical writer is drafting an internal guide for colleagues who will handle contracts through Claude. She needs the exact name of every action that the team's signature extension offers, spelled correctly, so the guide can be searched.

The extension is Lumin, and its listing in the Claude marketplace gives seven tools:

```
get_lumin_user_information
get_signature_request_on_lumin_by_id
cancel_signature_request_on_lumin_by_id
send_signature_request_on_lumin
get_workspace_list_of_user_on_lumin
upload_file_to_lumin
lumin_markdown2pdf
```

She can sort the seven into three groups. Three tools concern signature requests: sending one, retrieving one and canceling one. Two concern the account, namely the user's information and the user's list of workspaces. The remaining two concern documents, with one for uploading a file to Lumin and one for converting Markdown into a PDF.